**Should I rewrite the prompt when a refusal comes back with `recommended_model` filled in?**

*That's my usual reaction to any refusal from the Claude API.*

Rewriting targets the wrong cause here. With server-side fallback (beta header `server-side-fallback-2026-07-01`), a refused response whose `recommended_model` names a model means that the named model was rate limited or overloaded, so the obstacle was capacity. There are two fixes. You can send the request directly to the model named in `recommended_model`, or you can raise your rate limits for that model. Rephrasing is the remedy for a different case: a refused response with a `fallback_message` entry, which shows that a fallback model ran and also declined.